**If I just want my CoDesign layout to feel moodier or more retro, should I use the brand skill for that?**

No, a loose change of look is outside its purpose. The brand skill in the CoDesign plugin, listed in the Claude marketplace, is for applying a brand kit or brand style to an existing CoDesign / CE.SDK design. Its description calls this "a rules-governed restyle (recolor + refont + logo + treatment by role), not a free-form style change". The work therefore covers colors, fonts, the logo and treatment by role, all under rules. A request for a moodier or retro feel with no brand kit or brand style behind it is a free-form style change, which the description excludes.